"Prompt evaluation" is the second module of the Claude Academy course "Claude with Google Cloud's Vertex AI". After an introductory lesson of the same name, it covers a typical eval (evaluation) workflow, generating test datasets and running the eval. Two lessons on grading follow, titled "Model based grading" and "Code based grading", and a quiz on prompt evaluation closes the module.